**Giving a managed agent its next instruction**

After a Claude Managed Agents session exists, the user's request reaches the agent as an event sent to that session. The text goes inside a text block, the block goes in the event's `content` list, and the event is labeled with the type `user.message`. Python code then passes the event, wrapped in a list, together with the session's ID to `client.beta.sessions.events.send`.

```python
# client = Anthropic(); session was created earlier
turn = {
    "type": "user.message",
    "content": [{"type": "text", "text": "List the repos in the anthropics org."}],
}
client.beta.sessions.events.send(session_id=session.id, events=[turn])
```